The nested v2 bootstrap response, a configuration format that a bootstrap server returns to third-party (3P) Claude Desktop deployments, had a breaking change in v1.25927.0 (2026-08-04). Four keys moved. `deploymentDisplayName` and `deploymentDisplaySubtitle` were placed under `appearance`, while `endUserAttribution` and `userContentRendererUrl` were placed under `workspace`. The flat MDM (device management) key names were unchanged.